Someone who learned to build agents on LangChain `0.0.3xx` may find the newer approach confusing on first contact, because it encourages working nearer to the agent's own logic even though plenty of abstractions remain. Once understood, that logic can be much clearer than in earlier versions, and setting up and using agents is generally clearer too. This change in preferred practice came with the `0.1.x` line, called LangChain v1 in the March 14, 2024 Claude Cookbook tutorial "Claude RAG agents with LangChain v1".